Adding a new custom subagent to Claude Code, or changing one you already have, can be done in two ways. You can ask Claude in the conversation to do it, or you can work on the files yourself. For those reusable specialist workers, the files to edit are in either of these locations:

```
.claude/agents/
~/.claude/agents/
```